**Q: When a Plugin gets deleted via the API, what happens to its settings and to the people it was shared with?**

That depends on who owns it. With the Delete Plugin endpoint of the Claude Plugins API (`DELETE /v1/organizations/plugins/{plugin_id}`, for Claude Enterprise organizations only), the two cases are:

- **The organization owns the Plugin.** Its installation settings are deleted along with it.
- **A member owns the Plugin.** Its shares are withdrawn, and the owner loses the Plugin too.

In both cases the Plugin and all of its versions are permanently removed, just as if an administrator had deleted it in claude.ai. Don't treat the call as a way to merely unshare a member's Plugin, because the member does not keep it afterward.